**Q: Am I right that the Claude for Manufacturing supplier escape chain still does an 8D, even though the end goal is finding another vendor?**

You are. Step 3 of the supplier-escape-to-alternate-source chain in Anthropic's Claude for Manufacturing plugin records the corrective action, and the form it takes is the 8D. The skill singles out one part of that corrective action record: D7 addresses the system-level change. In the chain's order, the 8D comes after root cause has been established against the supplier in step 2 and after Gate 1, where a named person owns that determination. It comes before step 4, in which `supplier-quote-request` builds the request for quote (RFQ) package for an alternate source.